Claude Duet for Mac needs permission from the user, requested through macOS, before it sends notifications or uses the microphone, camera, photos, location, calendars, or reminders. The choices can be changed later in two places on the Mac: System Settings > Privacy & Security and System Settings > Notifications.